Shortening a large file before Claude sees it is the application's job. The Claude API text editor tool is client-side, so the developer's handler for the `view` command reads the file and must also cut the contents down before sending them back. The length to cut to is whatever the developer specified in the tool configuration as `max_characters`, a parameter that works with `text_editor_20250728` and later.